Marta runs the back office of a regional furniture distributor. Her week is split among supplier contracts, undocumented procedures, staffing questions and audit dates, and she wants one add-on for Claude that covers that spread of work. The Operations plugin in Anthropic's GitHub repository anthropics/knowledge-work-plugins fits that description. It is a business operations plugin that helps with vendor management, process documentation, change management, capacity planning, compliance tracking and resource planning, and it works with any ops team.

Marta uses Cowork, Anthropic's agentic desktop application, which is the product the plugin is primarily designed for. A colleague of hers who works in Claude Code can use the same plugin, because it also works there. Neither of them has to connect other systems first: the plugin runs standalone on the input they give it and does more once an ITSM, a project tracker or other tools are connected.